A shift supervisor looks at the plant map in the morning report, spots a red machine, and wants to tap it for a breakdown, see last week's trend, and check whether it is running this minute. The floor view in the daily-production-report skill of Anthropic's Claude for Manufacturing plugin does none of those three things. The floor view is a schematic of the plant floor with each machine's numbers placed where the machine sits, and it has no click-through detail, no per-machine trend and no live status. For the breakdown, the supervisor reads the OEE table below the schematic, which carries every machine's three OEE components: availability, performance and quality. As for what is running now, the schematic shows the state at the last export and says so in its own line: "State as of the last export, [timestamp]. Not live."